**Meter readings over a weak signal**

Field staff at a water utility photograph meter dials in basements with poor reception. To speed things up, Arjun's mobile app saves each shot as a heavily compressed JPEG, and the backend re-encodes it as WebP before calling Claude Opus 5.6. Responses are quicker, but digits are now misread.

Lossy formats such as JPEG or lossy-mode WebP shrink requests to the Claude API and can reduce latency. The cost is artifacts that can hurt model performance, especially when several compression passes are applied. Heavy JPEG compression, for example, can make text difficult to read.

Arjun's pipeline compresses twice, so he drops one pass and eases the setting on the other. To confirm the choice suits the task, he saves and opens the actual images sent to the API, rather than the originals on the phone, and checks that the digits are readable.